Automatic context management in Claude summarizes earlier messages when a conversation approaches the context window limit, but it does not discard them. The full chat history is preserved, and Claude can reference it even after summarization has taken place. The context window is the amount of content Claude can process and remember at once in a single chat. Code execution must be enabled for this feature to operate.